**Do I need to set Opus 5.5 to high effort before it can read a dense chart better than Opus 5 did?**

No. Anthropic reported on November 12, 2026 that Claude Opus 5.5, even at its lowest effort setting, read values off dense charts more accurately than Claude Opus 5 did at its highest. Effort is the setting that governs how long the model thinks about a request. Anthropic calls Opus 5.5 its best Opus model for vision and says it reads dense documents, charts, screenshots, and diagrams accurately. In Anthropic's view, that accuracy makes Opus 5.5 reliable for pulling data out of documents.